"Is the second attempt free, then?" asks the budget owner of a film-festival programming assistant that caches a season of submission notes and retries refused Claude requests on another model.

It isn't free. Fallback credit, a Messages API beta (`fallback-credit-2026-07-01`), changes the price of one slice: the tokens the refusing model read from its prompt cache. When the retry sends the refusal's token, that slice is billed at the cache read price. The refusal itself and every other token in the retry cost what they normally do.

As an illustration, take 100,000 cached tokens and a fallback model whose input price is $5 USD per million tokens:

| Retry | Cost for those tokens |
|---|---|
| Without the token | $0.625 USD |
| With the token | $0.05 USD |

Cache read prices differ by model, so those figures describe this example only. Budget from the chosen fallback model's own prices.